**Code review: a SPIFFE federation rule that is too broad**

The change adds a Workload Identity Federation rule so that one SPIRE workload can call the Claude API. A federation rule decides which JWT-SVIDs (signed SPIFFE identity tokens) map to an Anthropic service account. The proposed fragment:

```json
"match": {
  "subject_prefix": "spiffe://prod.example.com/*"
}
```

**Comment 1: the subject covers everything.** That prefix matches every workload in the `prod.example.com` trust domain. Only one worker needs access, so give its full SPIFFE ID and omit the trailing `*`.

**Comment 2: no audience.** As written, the rule takes JWT-SVIDs issued for any audience, even those the workload requested for unrelated relying parties. Add `audience`, and set spiffe-helper or the Workload API call to request the identical value so Anthropic rejects the others.

**Comment 3: confirm the path.** Operators define SPIFFE ID paths, so check the registration entries. This cluster uses the `ClusterSPIFFEID` resource in spire-controller-manager, whose default is `spiffe://<trust-domain>/ns/<namespace>/sa/<service-account>`. VM and bare-metal workloads commonly use `spiffe://<trust-domain>/host/<hostname>/<service>`.

Suggested replacement:

```json
"match": {
  "subject_prefix": "spiffe://prod.example.com/ns/inference/sa/worker",
  "audience": "https://api.anthropic.com"
}
```

**Author's question:** "What if more workloads need access later?"

**Reply:** If every workload in the namespace should map to the same service account, scope by path segment with `spiffe://prod.example.com/ns/inference/*`. When a second namespace needs access, give it a rule and an Anthropic service account of its own, and leave this rule at its current width.